**Untrusted directories and Claude Code's trust prompt**

Starting Claude Code with `claude` in an untrusted directory brings up a workspace trust prompt. On August 8, 2026, version 2.1.225 gave a second command the same check, so both now behave alike in directories you haven't trusted. The command that gained the matching prompt in that release was `claude agents`.